Anthropic's business development representatives (BDRs) asked for their own version of Adam Ward's Claude Code sales digest. His team duplicated the prompt and changed one field, because BDRs map to accounts through a different relationship in the CRM than account reps do. The prompt structure and content rules carried over unchanged, and the BDRs were live within two days. Ward later repeated the process for the customer success and alliance teams.